After installing the MCP Inspector package, Aisha noticed an extra command on her machine called `mcpdo`. She assumed it was a fourth mode of the Inspector and searched the help of `mcp-inspector` for a switch that would start it, alongside `--web`, `--cli`, and `--tui`.

No such switch exists. The MCP Inspector, a tool for working with Model Context Protocol servers, installs two separate bins. One is `mcp-inspector`, the launcher that forwards arguments to the web, CLI, or TUI client. The other is `mcpdo`, the connection client, which is experimental.

`mcpdo` is not reached through the launcher, so Aisha runs it under its own name and not as an argument to `mcp-inspector`. It also takes no mode flag, which means `--web`, `--cli`, and `--tui` have no place in an `mcpdo` command.